An IT administrator is drawing up an inventory of every tool her company's Claude users can call, and she notices several entries that carry no Jira, Confluence or Loom in their names.

These are the general tools of the Atlassian connector for Claude, which is Atlassian's Rovo MCP Server. Alongside its app-specific tools, the listing shows six of them:

```
atlassianUserInfo
getAccessibleAtlassianResources
discover
executeRead
executeWrite
executeDestructive
```

For her inventory she can note two related points from the same listing. Claude can discover additional tools for Bitbucket, Goals, Projects, Teams, Focus and Talent on demand. And the read, write and delete operations that are available are controlled in the organization admin's Rovo MCP server settings, with Jira delete and project-administration tools off unless the admin enables them.